Creating a Claude project takes a few steps. Open Projects and click New project, then give it a name. If a Project coordinator switch appears, make sure it is off, because that is what lets the project be shared with a team. Click Create project, add the files, and enter the project's instructions. From then on, start new chats on that subject inside the project. Sharing with a team is available on Team and Enterprise plans.